Anthropic's approval can take some time to arrive at AWS when a platform onboards an end customer to Enterprise Frontier Safeguards (EFS) on Amazon Bedrock. If the platform tries to save the customer's S3 bucket and KMS key on their Bedrock project before then, the AWS CLI call fails, and retrying in a few minutes is the remedy. This timing gap shows up as a `ConflictException` returned by `aws bedrock put-project-data-retention-storage`.